**My Python code keeps one dict of thinking options and only overwrites `type`. Is it fine to leave the other keys there when I switch Claude's thinking off?**

No, clear them out. On the Claude Messages API, once `thinking.type` is `"disabled"` or `"between_tools"`, the `thinking` object takes no other field. Build a fresh dict that holds `type` alone, with the value your model accepts:

```python
# Claude Haiku 5.5
thinking = {"type": "disabled"}

# Claude Sonnet 5.5
thinking = {"type": "between_tools"}
```

Pass that dict as the `thinking` argument of `client.messages.create`. The rule is identical for both off values, so merging shared defaults into the object is a mistake either way. Both models shown also need `high` effort or lower before they allow thinking to be turned off.